**Where a team's AI impact assessment conventions are stored**

Who signs off on an AI impact assessment, how deep one typically goes, what triggers one at the company, and which structure template was extracted from the team's seed (reference) assessment are all kept in one place. They sit beneath `## Impact assessment house style` in the practice profile at `~/.claude/plugins/config/claude-for-legal/ai-governance-legal/CLAUDE.md`. That file is what the `aia-generation` skill, in the ai-governance-legal plugin of anthropics/claude-for-legal, loads to learn the house style.